The starter template for a coding bootcamp's Claude projects has version numbers typed into it by hand, and an instructor rechecks PyPI, npm, NuGet and several other registries before each cohort. He would rather have a script read the current numbers from one place.

Anthropic serves them as JSON at a single address:

```
https://platform.claude.com/docs/sdk-versions.json
```

It holds the latest versions of the `ant` CLI, Anthropic's command-line tool for the Claude API, and of the client SDKs for Python, TypeScript, C#, Go, Java, PHP, Ruby and Rust (beta). His template generator can fetch that URL instead of visiting each registry.

One caution applies when a number jumps. Each major version of a client SDK sends one API version by default, and upgrading to a new major version is how a project moves to a new API version.